Kwame typed a supplier's domain into the MCP Inspector web client's **Import from Server Card…** dialog (available since 2.21.0) and got a list in which one row is disabled and another carries a badge. He's looking at the picker for the domain's AI Catalog, a file that lists Server Cards, the JSON descriptions of remote MCP servers. He chooses one server from it.

Each row shows where the server is **Listed by** and where it is **Hosted by**, and the **Other domain** badge marks rows where those differ. The disabled row is an entry whose card couldn't be fetched or validated; it stays visible with the reason, for instance a 404. Entries that describe the same remote URL are shown once. Nothing connects from this picker, and **Continue** only opens the next step.